Ms. Okafor teaches middle school science, and she has a finished digital design for a small bridge model. Her classroom has no 3D printer, so she needs to know what the pieces are, how they go together, and whether another material could work.

Claude 3D Builds, announced in beta by Anthropic on Dec 21, 2026, handles this in its "Build it" step. There a user gets parts and step-by-step instructions for the design. 3D printing is one route, but Anthropic says Claude can also help a user build with other materials, and that help includes printable templates. Ms. Okafor can therefore take the parts and the instructions from "Build it" and ask Claude for help making the bridge from another material, using printable templates.